A conference-planning startup nearly split its agent in two, one trusted and one supervised, because a single operation on its MCP server needed sign-off while the others did not. Claude Managed Agents (beta) handles that within one agent. Both the agent toolset and MCP toolsets accept a `configs` array, and an entry's `permission_policy` replaces the toolset default for the tool given in `name`. For `agent_toolset_20260401`, `name` is one of the toolset's available tools, such as `bash`. For an `mcp_toolset`, it is the tool name the MCP server reports. In Python:

```python
{
    "type": "mcp_toolset",
    "mcp_server_name": "venues",
    "default_config": {"permission_policy": {"type": "always_allow"}},
    "configs": [
        {
            "name": "<tool name reported by the MCP server>",
            "permission_policy": {"type": "always_ask"},
        },
    ],
}
```

This entry goes in `tools` when the agent is created. Reserve `always_allow` for an MCP server you trust.